Extended thinking and adaptive thinking are two distinct modes on the Claude API. Extended thinking is the manual mode found on earlier Claude models, and it is controlled with `budget_tokens`. Adaptive thinking leaves the amount of thinking to the model, with the effort parameter steering it. Claude Mythos 5.1, Claude Fable 5.2, Claude Opus 5.6 and Claude Sonnet 5.6 have adaptive thinking always on, and Claude Haiku 5.5 supports adaptive thinking too.